The TRES Finance Historical Balance Format report reconstructs balances at any past date and, unlike the Archives report, which is built on commit snapshots, it does not depend on a commit existing at that date. The report catalog of the tres-report-advisor skill makes it the default recommendation for most "historical balance" questions. Listed uses include month-end close without a prior commit, auditor balance confirmation and ad-hoc historical lookups.